Executor with advisor, and orchestrator with workers: these are the two common patterns for combining models on Claude Platform. In the first, an executor does the task and escalates hard decisions to an advisor. In the second, an orchestrator delegates bulk work to workers that cost less to run. Each is a multimodel strategy, meaning a pairing of a lower-cost Claude model with a frontier model so that most tokens are billed at the lower rate.